**Q: Quality checklist in the algorithmic-art skill?**

The algorithmic-art skill in the anthropics/skills repository, which instructs Claude in making p5.js generative art, names five craftsmanship criteria:

- **Balance** means complexity without visual noise and order without rigidity.
- **Color Harmony** calls for thoughtful palettes, not random RGB values.
- **Composition** asks that visual hierarchy and flow be maintained even in randomness.
- **Performance** requires smooth execution, optimized for real time if the piece is animated.
- **Reproducibility** means that the same seed always produces identical output.

A seed is the number that fixes the random sequence. The skill sets it like this:

```javascript
let seed = 12345; // or hash from user input
randomSeed(seed);
noiseSeed(seed);
```